Starting another Claude Code background session in a folder that already appears in your session list doesn't require typing its path again. Select that folder's group, type the prompt, and the new session is sent to the selected row's directory. This works when agent view, the research preview screen opened by `claude agents`, is grouped by directory; `Ctrl+S` toggles the grouping between state and directory.